**Q: Once Anthropic puts a Claude feature into beta, it's guaranteed to get a full release eventually, isn't it?**

No, there is no such guarantee. Not every Claude feature labeled beta or research preview graduates. Some of them become a permanent part of Claude, others don't, and Anthropic sometimes removes features that don't work out. That holds for beta features too, even though beta is the later of the two stages and means a feature is stable enough for regular use. Both labels indicate a feature that is still evolving and isn't yet generally available. Feedback helps inform Anthropic's decisions about these features, and you can send yours to the Support team.